Concert promoters using a ticketing platform should get a Download button for the sales summary that Claude builds after each show. The developer has the session ID saved and needs to turn it into a file.

In Claude Managed Agents (beta), the summary is the deliverable of an outcome, a rubric-graded goal sent as `user.define_outcome`. The agent writes it to `/mnt/session/outputs/`, a directory that self-hosted sandboxes lack. Retrieval goes through the Files API in this order:

1. Wait until the session is idle. A grading event alone isn't enough, because `needs_revision` means the agent keeps working.
2. Call `files.list` with `scope_id=session.id` to find that session's files.
3. Send the `managed-agents-2026-04-01` header on that call, since `files.list` needs it for `scope_id`.

The third step is easy to miss: the SDK's automatic beta header is set on `client.beta.sessions.*` calls, and `files.list` is a Files API call.